A saved checkpoint, the signed commitment to a log's entries that later runs compare against, describes one organization's log under one origin string. Child organizations each have their own, so their verification state cannot be pooled. In `axt-verify`, Anthropic's verifier for the beta Access Transparency transparency log, a state file that belongs to another origin causes exit status `2`, a usage or configuration error. The correct setup for a parent-organization Compliance API key is a separate verification, with its own state, for every child organization.